**Q: Our org doesn't review skills, yet the one I just published in Claude isn't showing up for my coworkers. What's holding it?**

Security scanning may be the reason. On Claude Team and Enterprise plans, when an organization doesn't require review, a skill you publish goes into the organization's library and is available for everyone in the organization to install.

If your organization has security scanning turned on, though, the skill isn't listed for other people until it passes the scan. That usually takes a few minutes, so have your coworkers look again shortly.